**Traffic that skips the self-hosted Agent Proxy**

Traffic that skips the proxy needs planning when you apply the runner egress rule, which limits a self-hosted Claude Code runner's user to the address and port of the self-hosted Agent Proxy (public beta). Plan for it in four places: the orchestrator that starts runners, the orchestrator's `spawn-runner` hook, lifecycle hooks, and pushes that the runner makes with your own git credentials.